**Do token counting calls need the user profile header too? They don't generate anything.**

Send it on those calls as well. A user profile identifies one of your end customers to Anthropic, and a `passthrough` profile is one created with `access_type` set to `passthrough`, for example for a company that buys API access from you. When a Claude API conversation runs under a `passthrough` ID and your token counting request carries another ID or none, the count can leave out the conversation's earlier thinking blocks (the reasoning from previous turns).

Put the conversation's `uprof_` ID in the `anthropic-user-profile-id` header of the token counting request, exactly as you do on the Messages requests for that conversation.